At hundreds or thousands of requests, differences in model speed and cost compound quickly. A simple task that runs through a premium model therefore wastes resources and, at scale, takes longer and costs more. This warning is part of the advice on choosing the right model for the job in "Building effective AI agents," Anthropic's guide to designing agent systems.